**Q: Is there some approval step on our side before a customer can drop our app from their Claude billing? I'd expect at least a heads-up.**

No heads-up comes. With Linked billing, where a customer's Claude organization pays for requests your app sends, the customer can unlink your app at any time. They do it themselves on their Linked platforms page at platform.claude.com/keys/linked-platforms, and Anthropic doesn't tell your app that it happened. Finding out is your product's job, so decide when it checks whether each customer is still linked.

Linked billing is part of Claude Platform OAuth, which is a Beta Service. Its endpoints, parameters and behavior can change during the beta, and it might not be suitable for production use.